**I've got the heavy multi-agent mode from Claude's orchestration example going, and now I just want a quick recap. Surely I need a fresh conversation for that?**

No, you can switch the mode off inside the same session. Orchestration mode is a session-level switch that makes the model fan work out to subagents by default. The Python example for the Claude API defines its own `ModeAgent` class, which starts with the mode on:

```python
MODEL = "claude-opus-5-6"

agent = ModeAgent(MODEL)
print(agent.turn(task))
agent.set_mode(False)
print(agent.turn("Briefly summarize what you found above, no fan-out needed."))
```

The first turn handles `task` with the mode active. After `set_mode(False)`, the exit notice travels with the next user turn as a mid-conversation system message, so the summary runs with the mode off. This requires a model and platform that support such messages.